Inference on Microsoft Foundry (formerly Azure AI Foundry) from the Claude for M365 add-in goes to `<resource>.services.ai.azure.com`, where `<resource>` is the organization's Foundry resource name, so that host is allowlisted for the Foundry direct path. An organization may route Foundry direct through a gateway or proxy of its own. In that case it allowlists the gateway's URL, and the resource endpoint receives no calls from connections made while the gateway is configured in `azure_base_url`.